"Like attempting college chemistry without the necessary background knowledge" is how Owen Henkel described what happens when students face complex material before they have mastered fundamentals. He tied the problem to large classes, where students often get minimal individual attention. Henkel spoke as Product Manager at an organization that had observed, in most educationally disadvantaged regions, many learners advancing without critical skills and accumulating knowledge gaps that compound. The organization is Rising Academies, the subject of an Anthropic customer case study.